Grace runs the office at a neighborhood church, and every Monday she faces the same question: how can Sunday's message reach people who missed it, or neighbors who never come? She has a recording of the sermon and very little time.

Pulpit AI is built for this kind of job. It is a tool that helps pastors and church teams communicate with and reach their congregation and local community. The process is direct: a pastor uploads a sermon and quickly receives 20+ pieces of content made from it. Grace's church could then share that material with members and neighbors.

Anthropic's customer case study describes Pulpit AI as a small company located in North America that builds on the Claude Platform, using Claude to produce the content.